The Compliance API's Activity Feed is where you read changes made in the Claude Console when you use Claude Models on Google Cloud (Anthropic managed). Turn on the Compliance API to get that record. It fills a gap in Cloud Audit Logs: the Admin Activity logs there show when someone opens the Claude Console, but they can miss what happens afterward.